Between one agent's result and the next agent's prompt, the session's agent does not have to step in. In Claude Managed Agents (beta), results produced inside a multi-agent run bypass the agent that the session runs and return to the program it wrote. Picking the following agents and composing their prompts is that program's job. The program is the workflow, and its execution is a workflow run.